While setting up a regulatory monitor, a compliance analyst at a pharmacy chain types a reporting threshold from memory. The figure differs from the one in a policy he pasted a few minutes earlier.

The cold-start-interview skill in Anthropic's regulatory-legal plugin tells Claude to check user-stated legal facts as they come up: rule citations, statute numbers, case names, deadlines, thresholds, jurisdictions and registration numbers. Where Claude can sanity-check such a fact, it does so before writing it into the configuration. If the analyst's statement conflicts with Claude's understanding or with something he pasted, Claude raises it and asks him to decide, in this form:

> "You said the threshold is X; my understanding is Y — can you confirm which goes in the profile? `[premise flagged — verify]`"

The analyst confirms which value belongs in the profile.